**Q: Hooks are basically tools under another name, aren't they? How do I prompt the model to call my hook?**

You can't, because the model doesn't know the hook exists. The Claude Agent SDK for Python treats the two as different things. A tool appears in the model's tool list, and the model chooses when to call it. A hook is a Python callback that the SDK fires automatically on lifecycle events, such as `UserPromptSubmit`, `PreToolUse`, `PostToolUse` and `Stop`. Pick by who should trigger the code. In the Agent SDK workshop demo, saving a memory is a tool (`save_memory`) because the agent decides what is worth keeping, while loading memories is a hook because it should happen automatically.